Inheritance is what keeps Claude Tag off in Slack channels that Claude joins later. Two conditions have to be in place: the **Enable Claude Tag in Slack** default is off, and stored `enabled: true` values have been cleared from workspaces and unapproved channels with the Claude Tag API (beta, Claude Enterprise organizations only). From then on, a channel that Claude is invited to inherits the default, and Claude stays off there.